**When a workflow run fails, I seem to see the same error twice on the Managed Agents stream. Is that a bug?**

It's expected. In Claude Managed Agents (beta), a workflow run is background work that the session's agent starts. A run that ends with a `result.type` of `error` emits the workflow run error event, `BetaManagedAgentsWorkflowRunErrorEvent`, before its `workflow_run.status_ended`, with the same `error`. If you alert on both events, you report one failure twice.

The error event covers two situations: a workflow run met an error, or an error kept a run from being created. Handle the second case too, since your code shouldn't assume that every error event belongs to a run that exists.